**Development cases in `modernize-verify`**

In the Code Modernization plugin for Claude Code, the development cases are the inputs, the legacy outputs and the `cases.json` file used while the modernized code was being built. Step 4 of the `/code-modernization:modernize-verify` command, which judges equivalence between old and new code, tells Claude never to touch them. The same step has Claude read any development generator or runner before running it, since some of these scripts delete their own inputs or outputs.